Testing and improving MCP (Model Context Protocol) servers, managing the evaluation suites used for that testing, and looking into the test results can all be done from Claude once it is linked to projects held in MCPJam. The link comes from a Claude marketplace listing named MCPJam, found at claude.com/marketplace/plugins/mcpjam, and it works for people who have an MCPJam account and access to a project.